**Tool calls that start in a widget**

Not every tool call in Claude Desktop on 3P comes from Claude. When a user installs a local MCP server as an extension, or sets one up under **Settings > Developer**, that server may show an interactive widget where a plain-text result would otherwise appear, and the widget is able to call tools too. Such widgets are named MCP Apps. Administrators keep control through organization settings: a tool that those settings block stays unavailable to the MCP App of a user-added local server.